# Decision Guide: Matching a TRES Finance Export to Its Checklist

The `tres-report-analyzer` skill, part of the TRES Finance plugin for Claude Code, analyzes TRES report XLSX exports. Its reference file `references/analysis-playbook.md` has a checklist per report type, and Claude is told to apply the one for the type it identifies.

**If the type is `EXTENDED_RAW_TRANSACTIONS`,** the report is Realized Gains & Losses. Expect four tabs: Summary Per Year, Summary Per Asset, Summary per Tx Activity (split by classification, for example trade, transfer or fee) and raw_data. From raw_data, Claude gives the number of transactions and their date range, the largest transaction by fiat value, realized gains against losses, and counts of unclassified transactions and of those missing cost basis data.

**If it is `ASSET_ROLL_FORWARD`,** use the Asset Roll Forward checklist. A False Safety Check in raw_data means Opening + Inflows - Outflows - Fees differs from Closing. Claude reports total rows, pass rate, failing rows (asset, wallet, gap amount), total internal transfer volume, and the top 5 assets by absolute inflow and by absolute outflow volume.

**If it is `ARCHIVED_BALANCES`,** the report is Asset Balances - Archives. Claude states total fiat value at the snapshot date, top holdings and the date range of snapshots. It identifies the assets that grew or declined most from earliest to latest snapshot, those that appeared or disappeared between snapshots, and the number of Historical versus Running balance discrepancies.

**If it is `RAW_BALANCES`, `HISTORICAL_BALANCE` or `RAW_BALANCES_V2`,** the report is Asset Balances, Historical Balance Format or Asset Balances V2 respectively. These share a checklist.

**`RECONCILIATION_LEDGER` and `COST_BASIS_ROLL_FORWARD`** denote Ledger Reconciliation and Cost Basis Roll Forward, each with a separate checklist.